Which entry is the broken one? An engineer at a farmers'-market ordering platform opens security sign-offs one after another, hoping to isolate the note that will not load.

The Security posture page in claude.ai will not point to it. All of an organization's attestation comments are loaded together, so one stored comment that cannot load brings up "This attestation may have a comment that couldn't be loaded." for every member. In that case the page does not say which comment is at fault, and a reload might not help.

There is a second possible cause: the page failed to load the comments for him. Then a reload can end the message, and another member might open the page without seeing it. He should reload first and avoid clearing anything, since clearing irreversibly deletes comments.